Product managers at a lab equipment supplier ask why their sales assistant declines certain customer questions. The Java backend already recognizes a refusal, meaning a Claude API response whose `stopReason()` equals `Optional.of(StopReason.REFUSAL)`, but it records only the time.

A refused response includes structured information in `stopDetails()`, with a category and an explanation. The Claude Java SDK wraps these in two layers of `Optional`: one around the details object and one around each field. Reading them takes nested `ifPresent` calls:

```java
response.stopDetails().ifPresent(details -> {
    details.category().ifPresent(category -> System.out.println("Category: " + category));
    details.explanation().ifPresent(explanation -> System.out.println("Explanation: " + explanation));
});
```

Each inner lambda runs only when its value is present, so a missing category or explanation causes no failure. The supplier's developer can send both values to the report that the product managers read.